The Messages API is the path for building with Claude that gives the developer the most control. On this path the developer writes the agent loop and runs their own tools and infrastructure. The other two paths, the Claude Agent SDK and Claude Managed Agents, both supply the agent loop and tool execution.